**Switched a chat to Claude Opus 5.5 and got a 400. Must be the leftover Claude Fable 5.1 thinking blocks, correct?**

Look elsewhere. A thinking block that the new model can't read never causes an error, because the Claude API drops it for that request. Two other causes fit a 400 on a model switch. First, your thinking setting may name a thinking type that the new model doesn't accept. Second, your code may have changed the system prompt, the tools or an earlier message during the switch. On a model with preserved thinking, which includes Claude Opus 5.5, that change fails the prefix check, the test that a thinking block's preceding content is unchanged, and the request can get a 400 error.